# The study-plan skill in the Law Student plugin

Anthropic's GitHub repository anthropics/claude-for-legal includes a Law Student plugin, and one of its skills, `study-plan`, handles long-term scheduling. Invoked as `/law-student:study-plan`, it builds or updates a plan for bar prep or exam prep. The plan is divided into phases, weights subjects by the student's weakness in them, and sets a daily session schedule that adapts to the session history kept in `study-plan.yaml`. Requests meant to trigger it include "build a study plan", "plan my bar prep", "schedule my studying" and "how should I study for [X]".

Two files supply the skill's starting context:

```
~/.claude/plugins/config/claude-for-legal/law-student/CLAUDE.md
~/.claude/plugins/config/claude-for-legal/law-student/study-plan.yaml
```

From `CLAUDE.md` the skill reads the bar jurisdiction, exam format and bar date, the current classes (for non-bar use), the weak MBE and essay subjects, the prep course and the target study hours per day. The YAML file is loaded only if it exists, and the instruction for it is to extend it and not to overwrite it.

The skill calls its output "a living plan, not a calendar export", because the schedule changes as the student actually completes sessions. The plan has a second purpose as well. The downstream bar-prep, flashcards, drill and irac skills get a shared schedule to honor, which spares the student from being asked "what do you want to study today" at the start of every session.

The skill also holds that a plan is "opinion, not doctrine". It tells Claude to flag time-per-topic figures as estimates, since they are general guidance drawn from typical commercial prep-course weightings and the student's real pace will differ. Subject weightings are treated with confidence, because they derive from the weak subjects that the student reported and from the student's session history.